**Caching and thinking on each commerce-agents shopping request**

Every request that the anthropics/commerce-agents shopping agent sends to the model through the Messages API marks the most recent persisted message with a cache breakpoint. That mark exists on the outgoing request and nowhere else. The same requests send thinking with a particular mode and level of effort. In the `shopping_agent_runtime` package, the breakpoint behavior is called `rolling_conversation_cache`, while the two thinking settings are `thinking_mode` and `thinking_effort`.